**`~/Claude/Projects` and merged duplicates**

`~/Claude/Projects` is the default location of the folder that holds the files an import brought for a duplicate project in Claude Desktop on third-party (3P). The folder carries the project's name, and the import appends a number such as `(1)` when a folder with that name already exists. Merging the duplicate into an existing project leaves those files in that folder. In version 20.10192.0 or later, the merge adds the folder to the existing project if it contains files. Earlier versions leave the folder unattached.